**I can't restart our hosted PgBouncer. What do I restart instead?**

*The pooler belongs to our cloud provider. I can flip it from transaction to session mode for the self-hosted Claude Managed Agents 0.20.0 upgrade, but I have no way to shut it down.*

Restart your servers right after the change. When PgBouncer changes mode without a restart, whether reloaded or provider-managed, some API requests fail and sessions can stop answering for several minutes unless the servers restart.

On Kubernetes:

```bash
kubectl -n cma-server rollout restart deployment -l anthropic.com/role=server
```

On Docker Compose, in the running stack's directory:

```bash
docker compose restart cma-server
```

The Compose service is `cma-onprem` on 0.15.0 or earlier. Wait for the restart to finish, then start a session as a check.